A Ruby beekeeping journal mixes sensor readings and chat turns in one array, then filters out the turns to send to Claude. Since the upgrade to Ruby SDK v2 (API version `2026-10-21`), the filter finds nothing, and no error appears.

```ruby
typed = messages.select { _1.is_a?(Anthropic::MessageParam) }
```

In v2, `Anthropic::MessageParam` is a union of `Anthropic::UserMessageParam`, `Anthropic::AssistantMessageParam`, and `Anthropic::SystemMessageParam`. A message object is an instance of one of those three, so `is_a?(Anthropic::MessageParam)` answers `false` for every turn. `grep` still matches against the union:

```ruby
typed = messages.grep(Anthropic::MessageParam)
```

The journal also has a `case` statement with a `when Anthropic::MessageParam` branch. That branch continues to match in v2 and needs no edit.